**Our grant in the Claude Console says it's over its seat limit. I figured that only blocks the extra people and everyone else keeps working. Correct?**

No, the effect is wider than that. Some programs that Anthropic issues to organizations have a seat cap, a limit on the number of members counted toward the grant. When the grant goes over that limit, the workspaces assigned to the program lose access, and they stay without it until your organization is back under the limit. To restore access, reduce the number of members counted toward the grant, then check again. Managing grants requires the organization Admin role.